Claude can collect and organize responses from interactive PDF forms once they have been filled out. The user uploads the completed forms and asks Claude to extract the data into an Excel spreadsheet. For conference registrations, the request might call for one row per attendee, columns for all form fields, and a summary tab showing response distributions and totals, which gives a quick overview of the results.